When a complex project runs for a long stretch, involves a multi-step process and has several different requirements to satisfy, it helps to use a model that can keep going with little human intervention. Among Claude's model families, the one that stands out at this kind of extended independent work is Claude Opus. Teams choosing it should expect a higher price and moderate latency in return.